"It's hung," a mobile developer writes about a build that has shown him nothing new for a while. Whether that is true is the first thing to settle.

The time chart in Anthropic's claude-tag-oncall plugin, which explains where one subject's wall-clock time went, starts its verdict from the null hypothesis. Before any chart, Claude is to say whether anything is actually stuck, and as of when.

Every interval of the window then goes into exactly one bucket:

- working
- waiting on its own child tasks
- start-up, from submission until the first visible work (this number is always stated)
- deliberate waits, such as sleeps and backoff
- waiting on infra
- blocked on a person, such as an approval gate or requested input (stated even at zero)
- stuck or retrying without progress
- unaccounted

The developer's build may turn out to be waiting on child tasks or an approval.